**Q: Where do I list the skills and MCP servers my employees could receive from the Claude in Office bootstrap example?**

List them in `config.py`. In the Python reference server for the Claude in Office `/bootstrap` endpoint, found in the anthropics/financial-services repository, `SKILLS` and `MCP_SERVERS` hold the full catalog of skills and MCP servers that you can hand out to employees. Edit both to describe everything you want available. What a given employee actually gets is a separate matter, decided by `RULES` in the same file: the server validates the caller's Entra ID token and returns per-employee `skills` and `mcp_servers` based on the first rule that matches.